`outputSchema` and `structuredContent` together form the typed output mechanism of the Model Context Protocol (MCP) spec, as described in the tool-design reference of the `build-mcp-server` skill, part of the `mcp-server-dev` plugin in anthropics/claude-plugins-official. The reference calls this mechanism first-class typed output and notes that clients can validate it. It does not reject the simpler approach: putting serialized JSON in a text block also works for tool results.

```typescript
// works: JSON inside a text block
content: [{ type: "text", text: JSON.stringify(result) }]
```